# Work items and the self-hosted environment worker in the Claude API

The beta Environments part of the Claude API reference documents a group of endpoints called Work. They manage the work items in an environment, and every one of them sits under the path `/v1/environments/{environment_id}/work`. The group has eight operations: Get Work Item, Poll for Work, Acknowledge Work, Record Heartbeat, Stop Work, List Work Items, Update Work Item and Get Queue Statistics.

A work item can stand for a session. When it represents a session that needs to be executed in a self-hosted environment, its work data is a `BetaSessionWorkData` object. That object has two fields: `type`, whose value is `"session"`, and `id`, a string holding the session identifier in the form `session_...`.

```json
{
  "type": "session",
  "id": "session_..."
}
```

Three of the eight operations are called automatically by the pre-built environment worker, a component provided in the SDKs and CLI for orchestrating sessions with self-hosted sandbox environments:

```
GET  /v1/environments/{environment_id}/work/poll
POST /v1/environments/{environment_id}/work/{work_id}/ack
POST /v1/environments/{environment_id}/work/{work_id}/heartbeat
```

In order, these are Poll for Work, Acknowledge Work and Record Heartbeat. Polling is a `GET` addressed to the environment and takes no `work_id`, while acknowledging and recording a heartbeat are `POST` requests addressed to one work item. The reference attaches the same note to all three: "They are included here as a reference; you do not need to invoke them directly."